**Are session operations available outside the Claude API?**

Yes, though in beta everywhere. Besides the Claude API, Claude Managed Agents sessions can be retrieved, listed, updated, archived and deleted on Claude Models on Google Cloud (Anthropic managed), on Claude Platform on AWS and on Amazon Bedrock. All four platforms carry the beta label for this feature. The beta header associated with it is `managed-agents-2026-04-01`.